**Q: How do I get a renewed `tls.crt` and `tls.key` into the cluster? We installed our Claude Enterprise MCP tunnel with Helm and sign our own certificates.**

Update the `tunnel-tls` Secret, which is the one that `serverCertSecret` names. From the directory that holds the two new files, generate the Secret's YAML with a client-side dry run and pipe it into a patch:

```bash
kubectl -n mcp-tunnel create secret generic tunnel-tls \
  --from-file=tls.crt --from-file=tls.key --dry-run=client -o yaml |
  kubectl -n mcp-tunnel patch secret tunnel-tls --patch-file /dev/stdin
```

The command assumes the name `mcp-tunnel`. If your install has another install name, use that name in its place. Run this only after the new server certificate passes its check, and write both files to each install.